**Ultracode in Claude Code**

Ultracode is a Claude Code setting, not one of a model's effort levels. With ultracode on, Claude orchestrates dynamic workflows for substantive tasks, and it does so at whichever effort level the session runs at. Running it at levels other than `xhigh` requires Claude Code v2.1.284 or later. Ultracode is unavailable in two cases: when workflows are turned off, and when the model doesn't support `xhigh` effort, as with Opus 4.6 and Sonnet 4.6.